Grace's script for handling incoming customer emails has grown into a tangle. Some messages need sorting by type, some need several steps in a row, and some checks could run side by side. She also wonders whether to let Claude choose the steps itself.

The last topic module of the Claude Academy course "Claude on Google Cloud", named "Agents and workflows", treats these design choices. Three lessons cover workflow patterns: "Parallelization workflows", "Chaining workflows" and "Routing workflows". They correspond to her side-by-side checks, her sequential steps and her sorting. "Agents and tools" and "Environment inspection" follow. The final lesson, "Workflows vs agents", compares the two approaches and bears on her open question. After the module's quiz, only the course's final assessment remains.